**Where does the cache marker go on a Claude system prompt, and how is the key spelled in PHP? I keep guessing at the casing.**

It is `cacheControl`, in camelCase, and it belongs on the last text block of the system prompt. For prompt caching in the Anthropic PHP SDK, pass `system:` as an array of text blocks:

```php
$message = $client->messages->create(
    model: 'claude-opus-5-6',
    maxTokens: 16000,
    system: [
        ['type' => 'text', 'text' => $longSystemPrompt, 'cacheControl' => ['type' => 'ephemeral']],
    ],
    messages: [['role' => 'user', 'content' => 'Summarize the key points']],
);
```

Plain array shapes with camelCase keys are the idiomatic form in this SDK. If your system prompt has several blocks, the final one carries `cacheControl`.